Two needs came up in the same afternoon for Sofia, a data engineer using Claude Code. She wanted Claude to know her team's conventions for pipeline tests while they worked through a change together. She also wanted a side investigation of old scripts done apart from that discussion, with only the findings brought back.

Skills and subagents divide along exactly this line. A skill adds knowledge to the current conversation: when it activates, its instructions join the existing context, meaning the material that Claude is already working with. A subagent runs in a separate context, isolated from the main conversation. It receives a task, works on it independently, and returns results.

Sofia's testing conventions therefore become a skill, since she wants them inside the ongoing conversation. The script investigation goes to a subagent, which does the work separately and reports back.